**Unbilled text that still uses context on Claude Sonnet 5.6**

Anyone tallying context window use or a task budget for Claude Sonnet 5.6 has one more item to count, and it never shows up as a charge. The Claude API inserts this text itself, whether or not the developer supplies a system prompt, and developers can't switch it off with any parameter. Users may see traces of it, since the model might repeat the text or mention how fast it writes. The item is a brief system prompt note stating the approximate writing speed of Claude Sonnet 5.6.